# FAQ: does the wait tool go or stay when I undo async calls?

Some 400 errors in the Claude Messages API are fixed by turning async calls into ordinary calls: end each running call, replace its first result with one final result, and remove its late results (results that follow an earlier result of the same call). The wait tool, named `wait`, is removed only when the fix calls for it.

**My model returns `does not support async tools`, and I want to keep it.**
Convert the async calls and remove the wait tool from `tools`, since its presence alone makes a request one that uses async tools. The other option is a model that supports them.

**The error says `not available for HIPAA-configured organizations`.**
An organization with HIPAA readiness enabled can't use async tools. Convert the calls and remove the wait tool.

**A progress update carried `tool_reference` blocks that Claude might need.**
Claude never receives blocks that you strip from a progress update or a late result. Convert that one call, and give it a single final result holding only those blocks. The wait tool remains in `tools`, and the other calls can stay async.

**I need to shorten a conversation that has running or late results.**
Compaction at a token threshold, a `context_management` edit, works with async tools and needs no conversion. The exception is a conversation whose `messages` contain a `compaction` block that compaction on demand returned. The API rejects threshold compaction there, and you must convert the async calls before using the `compaction` parameter again. That fix doesn't ask you to remove the wait tool.

**What does conversion cost?**
It invalidates the prompt cache from the first edited message, or from the start if the wait tool is removed. With thinking blocks, it can also fail the prefix check.